**Is the external ID the only thing guarding the roles Anthropic assumes in my EFS bucket's AWS account?**

No. For each retained-data role in Claude Platform's Enterprise Frontier Safeguards (EFS) S3 setup, the trust statement `AnthropicRolesAssumeWithExternalIdAndPurpose` allows `sts:AssumeRole` only when four conditions hold together:

- `aws:PrincipalOrgID` is Anthropic's AWS organization.
- `aws:PrincipalArn` matches `anthropic-storage-broker-*` in Anthropic's AWS account.
- `sts:ExternalId` equals the bucket's external ID.
- `sts:SourceIdentity` is on that role's list, such as `anthropic-efs-read` for the `read` role.

You'll also see `AnthropicRolesNameTheirPurpose`. That statement permits `sts:SetSourceIdentity`, with the same organization, caller and source identity checks, and it has no external ID condition.